**Clean code, failing requests: look at the middle layer**

Your code never edits history, yet requests carrying thinking blocks to Claude Sonnet 5.6, a model with preserved thinking, reach the Claude API through a company gateway. What arrives may not match what you built if the gateway rewrites it. The same holds for a proxy or a library. Put its outgoing request beside your original and look for differences. The three append-only habits clear you of work on the prefix check only when no such rewriting happens in transit.